`anthropic` 0.1.0 is the first version of the official Claude API Rust SDK, which is in beta. The 0.0.x versions under the same name are a community crate whose interface is different. When `cargo add` selects a 0.0.x version, the cause is an outdated toolchain or an outdated `rust-version` in the project. Run `cargo remove anthropic`, update whichever is too old, and then add the crate again.